`DELETE /v1/organizations/telemetry_destinations/{destination_id}/workspaces/{workspace_id}` is the Remove a Telemetry Destination Workspace endpoint of the Claude API, available in beta. A telemetry destination can keep a workspace list that decides which workspaces' spans it receives. Each call to this endpoint takes a single workspace off that list, with the destination and the workspace both identified by the IDs in the URL path.